Multiple SDK instances and memory leaks in a React app using the Zoom Meeting SDK Web can mean the client is being rebuilt with each render. To create it once, the Zoom plugin's common-issues guide (anthropics/knowledge-work-plugins) stores it in a ref and assigns it from an effect with `[]` dependencies, guarded by a check that the ref holds nothing yet. The call that must leave the component body is `ZoomMtgEmbedded.createClient()`.

```javascript
// WRONG
function App() {
  const client = ZoomMtgEmbedded.createClient(); // Created every render!
}

// CORRECT
function App() {
  const clientRef = useRef<typeof client | null>(null);
  
  useEffect(() => {
    if (!clientRef.current) {
      clientRef.current = ZoomMtgEmbedded.createClient();
    }
  }, []);
}
```